On a freshly installed Linux laptop, Amara wanted Claude's shell commands restricted to certain folders and hosts. She turned the restriction on, saw an error at launch, and started reading about kernel settings and security profiles.

A simpler step comes first. The feature is Bash sandboxing in Claude Code, which limits where Claude's shell commands can write and which servers they can reach. It can fail at two moments: when Claude Code starts, or later, when it stops working partway through a session. On Linux and on WSL2, the `bubblewrap` and `socat` packages should be installed before any other fix for these startup and mid-session errors is attempted. Amara installs both packages. Only if an error remains does she move on to a more specific remedy, such as adding an AppArmor profile for bubblewrap on Ubuntu.